`session.compact` is continued whole past the user tier by sec-default, the security mod for organizations that ships in Claude Code. The user tier holds the plugins a person installs, so that person's own compaction hook does not run where sec-default is seated, and a conversation their plugin answers in place of a compaction is never installed. What a compaction leaves is therefore the engine's or the organization's own making. A person's plugin may still ask for a compaction, which the engine then makes.